"Run the linter before every commit" appears three times, in capital letters, in Andre's project instructions. Claude usually does it, but an occasional commit still goes out unchecked.

Repetition won't close that gap, because Claude Code treats CLAUDE.md as context that Claude tries to follow, with no guarantee of strict compliance. An instruction that has to run at a specific point, such as before every commit or after each file edit, belongs in a hook. Hooks in Claude Code execute as shell commands at fixed lifecycle events, and they apply regardless of what Claude decides to do. Andre should move the lint step out of CLAUDE.md and write it as a hook, leaving the file for facts like build commands, conventions and project layout.